**I think I can change permission rules in Claude Code without waiting for Claude to finish its turn. Right?**

Right, starting with Claude Code 2.1.234. You can open `/permissions` while Claude is working, and any rule you change takes effect for the rest of the current turn. That release also let you run `/add-dir <path>` mid-work.

In the fullscreen TUI (the terminal user interface), several more dialogs became available mid-turn with 2.1.234: `/add-dir`, `/autocompact`, `/theme`, `/help`, `/config` and `/advisor`. Note that the changelog ties this list of six dialogs to the fullscreen TUI.